**A message about policy on a remote machine**

Lena, a firmware developer, opens a Claude Desktop session on a test rig over SSH and sees "Your organization's policy isn't fully applied on" followed by the rig's name. She wonders whether her session is about to end.

Her session continues. Claude Desktop 3.6556.1 or later asks Claude Code on an SSH host which permission rules apply there, and this message follows a failed check. It advises asking an admin, or whoever manages the machine, to check its Claude Code managed settings.

The wording varies. If Claude Code says which settings it applies, the message also names the missing limits. On a device that uses the local configuration file, it can start with `The policy set in Setup` instead. It doesn't appear when the session already shows the sandbox's `overridden` message. Lena should pass the text to the rig's administrator.